**Supplying a client secret that the Admin Console won't store**

The Admin Console for Claude Desktop on 3P (third-party) keeps an OAuth client secret only when it is a Google Desktop-app secret of the form GOCSPX-…. When a provider requires any other secret for a `managedMcpServers` entry, a script prints it instead. That script is set in `oauth.clientSecretHelper`, and it wins over a value in `oauth.clientSecret` when both are present. A provider that asks for no secret needs neither field.